A hospital's project manager, Tomasz, is building a timeline for a Claude rollout. He has left a blank block for the agreement and compliance setup, unsure whether it depends on a separate process that his team must wait for.

According to Anthropic, self-serve HIPAA configuration lets healthcare providers, health plans, and data processors get started with Claude without waiting on a separate process. A hospital falls in the first of those groups. The reason there is no wait is that an eligible admin handles the setup alone, in one flow: reviewing and accepting the Business Associate Agreement (BAA), downloading the implementation guide, and enabling the HIPAA configuration.

Tomasz can assign that step to an eligible admin on Claude Enterprise or the Claude Platform (API). His plan should note that the configuration can't be turned off and that not every feature is covered; the Help Center and API docs hold the lists.